Building tests for frequently created work products is one tool in the discernment toolkit, the set of practices for validating Claude's work that Anthropic recommends in its Education Report "How people check Claude's work." The idea carries over from software to any field. A content writer can create rubrics for voice, tone, and format, and a lawyer can define policies and rules for checking generated contract language. By iterating with Claude, a person can turn such a validation test into a reusable skill and share it with colleagues.